**I already have a study schedule set up. I assume the law-student plugin's bar questions will lean toward whatever I'm covering this week. Correct?**

Correct. When a student has a study schedule, the `/law-student:bar-prep-questions` skill in Anthropic's claude-for-legal repository tells Claude to weight questions toward what the schedule lists for that week, so that fresh material gets drilled. This weighting is conditional on a schedule existing. The skill also loads `study-plan.yaml`, a file written by the plugin's `study-plan` skill, if it exists, and uses it to see which subject is scheduled for today and which subtopics are still weak.